One shell alias with a fixed two-minute lookback does all the log reading at a golf resort, where Claude checks tee times through a Claude Enterprise MCP tunnel. The alias missed both the startup messages and a failure from twelve minutes ago.

Each tunnel check has its own window. The connection check searches `tunnel-client` with no time filter. The tool-call test reads the last 2 minutes of `mcp-proxy` and has to run within 2 minutes of the call. Failure tracing reads the last 15 minutes of both containers.

```bash
docker compose logs tunnel-client | grep -E "relay authenticated|at capacity"
docker compose logs --since 2m mcp-proxy | grep "request completed"
docker compose logs --since 15m tunnel-client
docker compose logs --since 15m mcp-proxy
```

Run these in the deployment directory. The spelling differs by tool: the `docker compose logs` commands use a space, and the `kubectl logs` commands for Helm installs use `--since=2m` or `--since=15m`.